An accessibility auditing agent crawls client websites page by page, calling tools to inspect forms and menus. Its developer wrote a crude counter that kills the run after a set number of steps, sometimes halfway through a report. The agent was built on Claude Opus 4.6 and is being ported to Claude Opus 5.6.

Multi-step tool work like this is agentic work, and the Claude Opus 5.6 migration checklist suggests trying task budgets for it. The suggestion is listed for code coming from Claude Opus 4.8, 4.7, 4.6, 4.5 or 4.1. Task budgets are in beta, so the developer evaluates them in a development environment beside the home-made counter.

They shouldn't be confused with thinking budgets. Claude Opus 5.6 rejects those, and code from Claude Opus 4.6, 4.5 or 4.1 replaces them with an effort level.